Having watched Claude Desktop sort her downloads for a week, a product manager named Leonie wonders what else she could plug in. Her method so far has been asking colleagues in chat whether they know of similar add-ons.

What she installed was the Filesystem Server, one example of a Model Context Protocol (MCP) server. MCP servers extend AI applications by giving them controlled access to resources and tools, and a local one runs on her computer and exposes tools that Claude uses with her approval.

The place to look for others is the MCP Registry, at https://registry.modelcontextprotocol.io/. Servers published to the registry can be browsed there, so Leonie opens that address and looks for one that suits her work. If her workflow calls for something tailored, building a custom MCP server is another route, and remote MCP servers offer cloud-based tools and services.